A project manager at a construction company goes looking for last quarter's staff feedback round in Claude and finds it gone. She wants to know who removed it and how many answers went with it.

An administrator can look it up in the Claude API's compliance activity feed:

```
GET /v1/compliance/activities?activity_types[]=claude_survey_deleted
```

The `claude_survey_deleted` activity records that an organization admin permanently deleted a closed in-app survey together with every response collected for it. Its `survey_id` is the tagged ID of the deleted survey, such as "srvy_01HX...", and `response_count` is the number of submitted responses deleted along with it. The record also includes `actor`, which identifies who took the action, and an optional `created_at`. Because the deletion is permanent and covers all responses, the count describes answers that are gone.